**Three questions before tagging Claude in Slack**

Which tools and data must Claude be able to reach? Who besides you should be able to take the work over? Which standing conventions should govern it? Each answer points to a location. Work in a team channel is visible to everyone there and runs on connections an admin linked, while work in a one-to-one DM is seen by you alone. For Claude Tag, all three outcomes are settled by one choice, which is where you start the thread.